**What can I tell my manager about upgrade stability?**

*She wants one honest paragraph on whether Anthropic cares about not breaking our C# integration with Claude. I don't want to oversell it.*

You can say that the Anthropic C# SDK takes backward compatibility seriously, with the stated aim that users can rely on a smooth upgrade experience, and that the `Anthropic` package generally follows SemVer conventions.

To keep it honest, add the limits. Certain backward-incompatible changes may still ship in minor versions: changes to technically public internals that aren't intended or documented for external use, and changes not expected to impact the vast majority of users in practice. Mention as well that the Claude API version your requests use is the one that was current when your SDK's major version was released.